Moving files with `mv` may reach an app's `canUseTool` callback after an upgrade of the Claude Agent SDK for TypeScript, even in a mode that used to accept it. An allow rule avoids the callback:

```text
Bash(mv *)
```

The cause is release 0.3.340, which removed `mv` from what the `acceptEdits` permission mode covers, leaving the decision to `canUseTool` when no rule matches.